No room is left for a certificate authority (CA) replacement when a Claude Enterprise MCP tunnel already holds two CAs. A tunnel can reach that state simply by running on two clusters, if the tunnel stack on each was installed with a setup token. Each of those installs contributed one CA, and together they meet the tunnel's maximum of two. Sharing your own CA between the clusters is the recommended way to stay under the two-CA limit.